**Finding the signing keys and confirming the issuer at startup**

Before it can check a JWT signature, a Python Model Context Protocol (MCP) server has to learn where the authorization server publishes its keys. That location is `jwks_uri` in the authorization server's metadata. These lines fetch the metadata, stop with a `RuntimeError` if it names an issuer other than the expected one, and pass the key URL to PyJWT's `PyJWKClient`:

```python
metadata = httpx2.get(METADATA_URL).raise_for_status().json()
if metadata["issuer"] != ISSUER:
    raise RuntimeError(f"Unexpected issuer: {metadata['issuer']}")
self.jwks_client = jwt.PyJWKClient(metadata["jwks_uri"], timeout=5)
```

`ISSUER` is the exact expected issuer and `METADATA_URL` is the metadata's address. The code belongs in the constructor of a `TokenVerifier` subclass and runs at startup, where an unreachable authorization server makes the process exit.